**Getting access before building a vulnerability review tool**

Nadia works at a company that audits firmware for industrial controllers. She already calls other Claude models through the Claude API and assumes she can swap in `claude-mythos-5` the same afternoon.

Claude Mythos 5 has an extra requirement. It is available only to organizations that have been verified through one of Anthropic's verification programs. The Cyber Verification Program is one example of such a program. Verification applies to the organization, so knowing the model ID is not enough.

To request access, Nadia's company applies to the program that covers its use case. For defensive security work like firmware auditing, the Cyber Verification Program is the natural one to check first: https://support.claude.com/articles/14604842. Her project plan should place that application ahead of any work that depends on calling Claude Mythos 5.